Ravi's desktop app shows users how full the conversation's context is. To draw that card, he runs the `/context` command and picks numbers out of the markdown table it prints with regular expressions, which he finds fragile.

The Claude Agent SDK for TypeScript delivers this information as data. Version 0.3.232 added a structured `context_usage` payload to `/context` result messages, described by the new `SDKContextUsage` type. It was added so that consumers can render the context-usage card without parsing the markdown table.

On 0.3.232 or later, Ravi reads `context_usage` from the `/context` result message, types it as `SDKContextUsage`, and deletes the parser. Version 0.3.352 later added an `id` to each category in this structured usage, so his app can find a row without matching its display name.